Task first, content second, rules third, output format fourth and reminders last: that order organizes Anthropic's example prompt for moderating a batch of user messages with the Claude API. The task line reads "Determine the messages to moderate, based on the unsafe categories outlined below." The content sits between `<messages>` tags. The rules are the unsafe categories, each on its own line between `<categories>` tags. A JSON format for the reply comes after them, and a list headed "Important Notes" closes the text. In the Python code, the assembled string is named `assessment_prompt`.